Devon, a FinOps analyst, keeps a spreadsheet with a single "tokens" column per employee and cannot tell whether the big numbers come from fresh prompts, cached context or long answers. The legacy per-user token usage report for Claude Enterprise, `GET /v1/organizations/analytics/user_usage_report`, separates these for any API key with the `read:analytics` scope.

Each row reports `uncached_input_tokens`, `cache_creation` (input tokens for cache creation), `cache_read_input_tokens` (input tokens read from the cache) and `output_tokens`. It also carries `requests` and `server_tool_use.web_search_requests`, the number of web searches made. `total_tokens` is the count across all token types, and it is the value that the default `order_by` sorts on, so the first rows are the largest overall consumers. Devon can give each field its own column. If he were building a new integration, the endpoint to use would be `GET /v1/organizations/analytics/usage`.